**Worked example: replacing a member of an RBAC group in Python**

An administrator wants to set up an RBAC (role-based access control) group, look at a role's permissions, and later swap one member for another. The Anthropic Python SDK covers this with `client.organization.rbac_groups` and `client.organization.rbac_roles`.

```python
def create_group(client, **group_params):
    return client.organization.rbac_groups.create(**group_params)

def role_permissions(client, rbac_role_id):
    role = client.organization.rbac_roles.retrieve(rbac_role_id)
    permissions = client.organization.rbac_roles.permissions.list(rbac_role_id)
    return role, permissions

def swap_member(client, rbac_group_id, old_user_id, **member_params):
    members = client.organization.rbac_groups.members
    members.add(rbac_group_id, **member_params)
    members.remove(old_user_id, rbac_group_id=rbac_group_id)
    return members.list(rbac_group_id)
```

`create_group` sends POST /v1/organizations/rbac_groups and returns an `RBACGroup`. The group can afterwards be read with `retrieve(rbac_group_id)` (GET), changed with `update(rbac_group_id, **params)` (POST) or removed with `delete(rbac_group_id)` (DELETE), all on /v1/organizations/rbac_groups/{rbac_group_id}. The first two return `RBACGroup` and the last returns `DeletedRBACGroup`. `list(**params)` returns `SyncPageCursor[RBACGroup]`.

`role_permissions` only reads, as every role method in the SDK does. It gets an `RBACRole` from GET /v1/organizations/rbac_roles/{rbac_role_id} and a `SyncPageCursor[RBACRolePermission]` from the `/permissions` path beneath it. To see all roles, `rbac_roles.list(**params)` calls GET /v1/organizations/rbac_roles and returns `SyncPageCursor[RBACRole]`.

In `swap_member`, `add` sends a POST to /v1/organizations/rbac_groups/{rbac_group_id}/members and returns an `RBACGroupMember`, and `list` sends a GET to the same path and returns `SyncPageCursor[RBACGroupMember]`. The `remove` call is shaped differently: the user ID is positional and `rbac_group_id` has to be a keyword argument. It sends DELETE /v1/organizations/rbac_groups/{rbac_group_id}/members/{user_id} and returns `DeletedRBACGroupMember`.